A team reviewing which Claude Platform features in its stack are in beta might hope that an older model, such as `claude-opus-4-5-20251101`, or a newer one, such as `claude-opus-5-6`, changes the answer for automatic tool execution in the SDK. It does not. The helper that handles the agentic loop, error wrapping and type safety has beta status on every model, whichever one the application selects. Anthropic's SDKs call this helper the tool runner.